Olu is an Owner of a Claude Enterprise organization at a medical billing firm. After the HIPAA configuration was applied, bringing local Claude Code and Cowork sessions under Anthropic's Business Associate Agreement (BAA), he assumed that anything outside the agreement would stay off unless he enabled it. Then he noticed a colleague working with Claude inside her code editor.

His assumption was wrong. Some features that the BAA doesn't cover are usable with no action from an Owner. The Claude Code extensions for VS Code and JetBrains are examples, and so are local MCP servers.

Because members can reach these features on their own, Olu's job is to communicate. He should identify every Claude Code and Cowork feature marked both **Available** and **Not covered**, then tell members to keep protected health information (PHI) out of all of them.